**A thread says `end_turn` but the session is out of budget**

In Claude Managed Agents (beta), a `session.thread_status_idle` event can carry `end_turn` even though the session has hit its spend cap. It happens when one request finishes the thread's turn and also pushes the total past the budget. Code that watches only thread events for `budget_reached` can miss the pause in that case. The dependable indicator is the `stop_reason` at session level, which reads `budget_reached`.